# Model-by-Model Notes: Feature Availability on the Claude API, Mid-June to July 2026

**Claude Fable 5 and Claude Mythos 5.** Anthropic restored access to both models on July 1, 2026. Both were on the availability list for `code_execution_20260120`, described below.

**Claude Sonnet 5 (`claude-sonnet-5`).** Launched June 30, 2026, it offered a 1M token context window and up to 128k output tokens. Its tools and platform features matched those of Claude Sonnet 4.6 with one gap: Priority Tier was not available on Claude Sonnet 5.

**Claude Opus 4.7 (`claude-opus-4-7`).** Fast mode, requested with `speed: "fast"`, was deprecated for this model on June 25, 2026. Removal was set for July 24, 2026, after which such requests would return an error.

**Claude Opus 4.8.** Fast mode on this model was the migration path for Claude Opus 4.7 users.

**A tool version that spans families.** The code execution tool version `code_execution_20260120` added REPL state persistence and was the minimum version for programmatic tool calling. On June 18, 2026, seven SDKs gained support for it: Python, TypeScript, Go, Java, Ruby, PHP, and C#. Adopting it meant setting the tool's `type` to `code_execution_20260120`, and no beta header was required.

| Family | Models that could use `code_execution_20260120` |
|---|---|
| Fable | Claude Fable 5 |
| Mythos | Claude Mythos 5 |
| Opus | Claude Opus 4.5 and newer |
| Sonnet | Claude Sonnet 4.5 and newer |